The Ubersuggest plugin for Claude includes SERP analysis, where SERP stands for search engine results page. According to the plugin's marketplace listing, this feature lets a user see who ranks for a keyword. It adds page-level metrics and a click distribution, which the listing describes as estimated. Among the tools listed for the plugin is `estimate_serp_clicks`.